**New to this integration. Does the La Growth Machine extension give Claude any tools for identities or members?**

Yes, three tools in the La Growth Machine extension for Claude fall into that group. Two of them concern identities: `list_identities` and `save_identity_preference`. The third, `list_members`, concerns members. Of the three, `save_identity_preference` is the only one named for saving rather than listing, and La Growth Machine does include "save AI-generated preferences" among the things Claude can do through the extension. All three names appear in the tool list on the extension's Claude marketplace listing.